**Q: So Blast Radius isn't a real lock on dangerous commands, and I'd still want permission rules to block something outright?**

That's right. The README for Blast Radius, a Claude Code mod, puts it this way: "This is a safety net, not a permission system." It points to permission rules for a hard block.

The mod pauses a risky Bash call, shows what the command would change, and waits for Proceed or Cancel. It holds the call but doesn't sandbox it. Once you press Proceed, the command runs as written. For a command that should never run, set up a Claude Code permission rule instead of depending on the pane.